**Advisor nudge loop: control flow in Python**

The nudge loop drives the beta advisor tool, with `claude-haiku-5-5` executing and `claude-opus-5-6` advising. It resends on `pause_turn`, exits on anything but `tool_use`, and reminds an executor that has not called the advisor. `run_your_tools` is your own dispatch returning `tool_result` blocks, and `NUDGE_TEXT` is your reminder string.

```python
client = anthropic.Anthropic()
NUDGE_TURN, MAX_TURNS = 2, 10
tools = [{"type": "advisor_20260301", "name": "advisor", "model": "claude-opus-5-6"}]  # plus your tools
messages = [{"role": "user", "content": task}]
advisor_called = False

for turn in range(1, MAX_TURNS + 1):
    response = client.beta.messages.create(
        model="claude-haiku-5-5",
        max_tokens=4096,
        betas=["advisor-tool-2026-03-01"],
        tools=tools,
        messages=messages,
    )
    messages.append({"role": "assistant", "content": response.content})
    advisor_called = advisor_called or any(
        block.type == "server_tool_use" and block.name == "advisor"
        for block in response.content
    )
    if response.stop_reason == "pause_turn":
        continue
    if response.stop_reason != "tool_use":
        break
    results = run_your_tools(response.content)
    if results:
        messages.append({"role": "user", "content": results})
    if turn == NUDGE_TURN - 1 and not advisor_called:
        messages.append({"role": "user", "content": NUDGE_TEXT})
```